**Claude Code GitHub Action: CI triggers for Claude's pushes**

The Claude Code GitHub Action can push commits to your repository, and those pushes produce GitHub events such as `push` or `pull_request`. If CI isn't running on them, open the CI workflow and check that its triggers include those events. A trigger on pull request events looks like this:

```yaml
on:
  pull_request:
    types: [opened, synchronize, ready_for_review, reopened]
```